# "I can't find it": missing screens, controls and emails on Claude Platform on AWS

Administrators of Claude Platform on AWS work in the standard Claude Console, and some things they look for are delayed or absent by design.

**The HIPAA compliance card is missing.** Enabling HIPAA readiness takes an active private offer for Claude Platform on AWS, an organization without Zero Data Retention (ZDR), and a sign-in with the Admin role. Allow a day or more after accepting the offer. An organization with ZDR needs a separate organization in another AWS account, also with an active private offer. Readiness held by another Anthropic organization doesn't carry over.

**HIPAA readiness has no off switch.** None exists. The configuration is organization-wide and permanent, which is why the feature eligibility table and the description of what HIPAA readiness does not cover should be checked first.

**The BAA email never came.** Anthropic sends the record of accepting its Business Associate Agreement (BAA) to the account setup address. A copy reaches one more same-domain address only if it was entered before acceptance, an option that public email providers exclude. With a customer-managed encryption key on any workspace, the email might not be sent, so download the BAA from the **HIPAA compliance** card.

**A user can't be added to a workspace.** Workspace member management is unavailable, and AWS IAM policies on workspace ARNs decide access. Parts of the Admin API are unavailable as well, and AWS IAM manages organization membership.

**Claude Code has no dedicated screen.** Its usage is shown in the general usage view. The Claude Code workspace with automatic rate limits and the Claude Code Analytics API aren't offered.